# What diligence-issue-extraction Keeps and What It Passes On

In Anthropic's claude-for-legal corporate-legal plugin, the diligence-issue-extraction skill reviews M&A data room documents and calls itself the "judgment layer." Much of the surrounding work goes to other skills or to people.

| Work | Where it goes |
|---|---|
| Side letters, amendments and anything the bulk AI tool struggles with | Kept by diligence-issue-extraction |
| Bulk contract review and high-volume clause extraction | ai-tool-handoff, when the practice configuration shows Luminance or Kira in use |
| Aggregated findings | deal-team-summary, for the deal team brief |
| Contract-level extractions | material-contract-schedule, for the disclosure schedule |
| Findings implying a discrete pre-closing action | closing-checklist |
| Borderline materiality calls | A human |

The first two rows divide documents by volume and nuance. The skill states that it does not replace bulk AI review, so it sends the high-volume work out and retains the nuanced documents.

Third-party consents are only part of what closing-checklist receives. Five kinds of pre-closing action qualify:

- shareholder votes or other corporate approvals;
- regulatory filings and approvals;
- counterparty consents, whether change-of-control, anti-assignment or triggered by a most favored nation (MFN) clause;
- releases, terminations or pay-offs, including employment releases tied to change of control, payoff letters and lien releases;
- escrow or holdback mechanics, meaning an indemnity escrow, an R&W (reps and warranties) insurance deliverable, or a holdback tied to a specific issue.

Two tasks stay outside the skill altogether. On a close materiality case, it applies the threshold and leaves the decision to a person. On reps and warranties, it supplies the findings that inform them and does not negotiate.